# Timeline of a Customer-Initiated Zoom Cobrowse Session

This sequence follows the example pages in the Zoom Cobrowse SDK get-started guide, part of the partner-built Zoom plugin for Claude in anthropics/knowledge-work-plugins. The customer's website runs the SDK, and the support agent works from a separate page.

**The customer page opens.** Its start button is disabled and reads "Loading...".

**Initialization succeeds.** The callback of `ZoomCobrowseSDK.init` stores the session in a variable named `sessionRef`, registers a PIN listener and enables the button under the new label "Start Support Session".

**The customer clicks.** Inside a try/catch, the handler fetches a JSON Web Token (JWT) from the developer's server and calls `sessionRef.start({ sdkToken: token })`.

**The PIN arrives.** The listener handles the `pincode_updated` event:

```javascript
session.on("pincode_updated", (payload) => {
  console.log("PIN Code:", payload.pincode);
});
```

The guide treats `payload.pincode` as the authoritative PIN for agent join. The example page displays it with the message "Share this with your support agent".

**The agent page loads the portal.** Agents connect through an embedded iframe that loads the Zoom-hosted agent portal. That iframe carries this permissions attribute:

```html
allow="autoplay *; camera *; microphone *; display-capture *; geolocation *;"
```

The entries cover auto-playing media, camera access, microphone access, screen capture and location services.

**The agent joins.** The agent enters the customer's PIN in the iframe. In the guide's test steps, the agent should then see the customer's browser, and both sides should show "Connected" status.